`source.zoom.us`, the host for the Zoom Video SDK's CDN build, is blocked by ad blockers, warns the `build-zoom-video-sdk-app` skill in the partner-built Zoom plugin of Anthropic's knowledge-work-plugins repository. The skill recommends self-hosting the SDK to avoid problems. Its example downloads version 1.12.0 with curl and loads the local copy through a script tag:

```bash
curl "https://source.zoom.us/videosdk/zoom-video-1.12.0.min.js" -o js/zoom-video-sdk.min.js
```

```html
<script src="js/zoom-video-sdk.min.js"></script>
```